Asked which speed-up for a Claude API workload carries the smallest risk to quality, an engineer may have a reasonable candidate and no eval run behind it. An eval is the project's test of whether answer quality held, and without its result the words "free" and "safe" overstate what is known. An honest reply does two things: it ranks the candidate as low in risk, and it names the check that would confirm this. The phrase that fits such an unchecked change is "least likely to change the answers".